85% is the share of organizations working with one healthcare technology company that were said to be already running AI in production at the time of Anthropic's event "The Briefing: Enterprise Agents." The number came up as evidence of how fast adoption was moving in healthcare. It refers to organizations that work with Epic, and it was stated by Seth Hain, the company's SVP of R&D, in conversation with Jonathan Dahlberg.